A roadmap that is revised often may point to an unclear strategy rather than to a team that responds well. For that reason, the frequency of roadmap changes is worth tracking. The advice, phrased as a possibility and not a certainty, comes from the roadmap-update skill that Anthropic includes in its product-management plugin in anthropics/knowledge-work-plugins.